A picture of shop load from three weeks ago has missed every job booked since then. When the schedule export is out of date, the load should therefore be reported as of the last refresh and not passed off as current. Claude gets this instruction from the `quote-build` skill of Anthropic's Claude for Manufacturing plugin, which points to the shared `absent-is-not-zero.md` file in ranking a stale figure shown as current as the worst outcome available.